**Q: When several dangerous things get flagged on one site, what does Claude do about it inside Presien's /loop?**

A: /loop is Presien's agentic intelligence platform for construction and mining worksites, and Claude connects to its site data through MCP servers. When /loop identifies a cluster of high-risk detections on a site, Claude pulls the relevant events, cross-references them against the company's documentation, and determines what action is needed, as Anthropic's case study on Presien describes it. A safety manager can also start the process by querying /loop directly, with a question such as "Where are my highest risk activities across all sites this week and what should I do about it?"